Fatima inherited a Model Context Protocol (MCP) server that indexes a law office's document folders. Reading its logs, she sees it send a question to the client before touching any files, which surprises her, since she expected requests to flow only from client to server.

The message is `roots/list`, a request that goes from server to client and asks for root URIs, the directories or files the server can operate on. A server typically uses it in two situations: when it needs to understand the file system structure, or when it needs to access specific locations that the client has permission to read from. Both describe an indexer like hers.

She should also note its status. The `roots/list` request is deprecated as of MCP protocol version 2026-07-28 and stays in the specification for at least twelve months.